A doctoral student tries to rerun last year's reading-comprehension experiment for a journal revision. The script pins `claude-opus-4-20250514` and `claude-sonnet-4-20250514`, and each call now fails. Her lab also hosts a small demo site on the same two models.

Both were retired on June 15, 2026. From that date, all Claude API requests to Claude Sonnet 4 and Claude Opus 4 returned an error, so retrying does not help. Anthropic recommended an upgrade for each:

| Retired model | Recommended upgrade |
|---|---|
| Claude Sonnet 4 (`claude-sonnet-4-20250514`) | Claude Sonnet 4.6 |
| Claude Opus 4 (`claude-opus-4-20250514`) | Claude Opus 4.8 |

The demo site can switch to the newer models. The experiment needs the originals to be comparable, and there was a route for that case: researchers could request ongoing access through the External Researcher Access Program.